Some structured data only shows up after someone actually interacts with a page, and some jobs require logging in to a website or account portal, clicking through several steps, or completing and submitting a web form, an online application or a job application. For that kind of automation on real websites, including basic page navigation, the Claude marketplace listing points to the TinyFish plugin.